`starting_date` is an optional query parameter on the Claude API's `GET /v1/organizations/analytics/connectors` (Get Connector Usage; Claude Enterprise plan, `read:analytics` scope). It marks the inclusive start of a date range as a UTC date in YYYY-MM-DD format, no earlier than 2026-01-01. Sending it enables rollup mode, in which the response holds one row per entity aggregated over the whole range instead of covering a single day. It cannot be combined with the single-day parameter `date`.

```
GET /v1/organizations/analytics/connectors?starting_date=2026-06-01
```